**My habit with Compose is to bounce just the container whose config changed. For the Claude Enterprise MCP tunnel that would be the proxy. Safe?**

It isn't, because restarting the proxy by itself can cut open calls. Stop the tunnel client first, then create both containers again together. Run this in the install's deployment directory after editing `config/`:

```bash
docker compose stop tunnel-client &&
  docker compose up -d --force-recreate mcp-proxy tunnel-client &&
  sleep 5 && docker compose logs mcp-proxy
```

While it stops, the tunnel client takes no new requests and allows open calls up to 60 seconds to end. The last part of the command prints the proxy's log, which should show `mcp-proxy listening`. Expect a gap in new requests on this host unless you use the no-gap procedure.